A financial coach filming an explainer wants ideas on where a chart would help, but he insists on making the final call himself. Descript designs Underlord, its Claude-powered agent, for this way of working. Its philosophy is that Underlord should be a "co-editor to assist in creation, rather than a tool that can one-shot to a final result," so the user stays in control while the agent handles tedious work. A user might ask, "Can you highlight parts of the script where an infographic might help me deliver my point?" and then review the suggestions and push back where they disagree. Aleks Mistratov, Descript's Head of AI Product, said: "Those types of collaborative workflows were impossible with one-shotting and workflows, and are far more possible now with the agent."